**The sales team wants decks, and IT waits for finished features**

A sales operations manager wants Claude Desktop to help with presentations, but her IT lead doesn't roll out beta features. She hears that the beta label is gone, yet the feature still isn't on in her app.

For third-party (3P) deployments, Claude Desktop v19.28495.1 (2026-12-15) moved Design and Slides from beta to generally available. That change didn't switch them on. They stay off until `artifactsEnabled` is turned on together with `artifactsDesignEnabled`, `artifactsSlidesEnabled`, or both.

For presentations alone, the IT lead turns on `artifactsEnabled` and `artifactsSlidesEnabled`. If the marketing group also wants Design, he adds `artifactsDesignEnabled`. In either case `artifactsEnabled` must be on.